`user.*` and `system.message` are the two kinds of events that an application sends to a Claude Managed Agents session (beta). Events in the `user.*` group, such as `user.message`, start the session and steer it as the work progresses. A `system.message` event has a different job: it appends system-level context to the session.